A territory review for a manager, an account plan, or a one-pager for a customer can all be made from facts that already sit in the CRM. Turning those records into a deck or document is something Claude can help with, on one condition: the salesperson must first give Claude access to their sales tools. That access is granted by adding a connector for the CRM, along with connectors for calendar and email.